**Q: What backup should be attached to a journal entry, going by Anthropic's journal-entry-prep skill?**

Seven items belong with every journal entry, according to the journal-entry-prep skill in Anthropic's Finance & Accounting plugin (anthropics/knowledge-work-plugins):

1. **Entry description/memo:** a clear, specific account of what the entry records and why.
2. **Calculation support:** how amounts were derived, such as a formula, schedule or source data reference.
3. **Source documents:** references to the underlying transactions or events, such as purchase order (PO) numbers, invoice numbers, contract references or the payroll register.
4. **Period:** the accounting period the entry applies to.
5. **Preparer identification:** who prepared it and when.
6. **Approval:** evidence of review and approval per the authorization matrix.
7. **Reversal indicator:** whether the entry auto-reverses, and the reversal date.